Time savings from a chat stop when you step away, because each step needs your direction. To get past that, a scientist can delegate an entire workflow, provided they can also tell whether the outcome is trustworthy. Two results come from learning this: a skill, tested, that performs a piece of your work as you would, and an agent delivering a weekly report on your field. The beta Claude Academy course AI Fluency for Scientists covers it under "Learn to work agentically."